US healthcare data has its own row in the frameworks table that Anthropic's Operations plugin gives Claude for compliance work. The three key requirements in that row are PHI protection (PHI being protected health information), access controls and audit trails, and the framework it names is HIPAA. The table belongs to the `compliance-tracking` skill in the anthropics/knowledge-work-plugins repository.